**Q: I expect the clinical-trial-protocol skill's safety tables to show p-values comparing adverse event rates between arms. Do they?**

No. In subsection 9.4.4 of Anthropic's clinical-trial-protocol skill (anthropics/healthcare repository), comparison between arms is descriptive only, with no formal statistical testing, though a risk difference may be calculated if clinically relevant.

Adverse events (AEs) are coded with the MedDRA terminology by System Organ Class and Preferred Term. Tables give n and % of participants with any AE, treatment-related AEs (Possible, Probable or Definite), Grade 3-4 AEs by CTCAE severity grading, serious AEs, AEs leading to dose reduction, AEs leading to discontinuation, and fatal (Grade 5) AEs. The denominator is the safety population, all participants with at least one dose.